Running an inside sales team, Bogdan spots that eight people across his watched accounts all showed the same kind of interest this week. Handling them one by one seems slow, and his reps have phone time on Thursday. The watchlist skill in the partner-built Common Room plugin (anthropics/knowledge-work-plugins) has a next step for this pattern: when several contacts show the same signal, enroll them or push them to a call list. The watchlist skill hands that work to another skill in the plugin, contact-actions, because sequences, call lists and CRM exports all go through it. The watchlist skill's own approved writes cover updating or creating champions, saving companies, adding to segments and leaving notes on accounts. For Thursday's calls, Bogdan would take the call-list option, which contact-actions carries out.